**`claude -p` without cached account data**

`claude -p` behaves differently when Claude Code has no cached account data. Claude Code 2.1.325 (November 13, 2026) changed it to wait for that data before sending its first request. As a result, the first run in a clean environment can begin a few seconds later than it otherwise would.